Any ID that turns up in a chat message's `generated_files` array can be used to download the file or to look up its metadata. Developers whose integrations already send those IDs to the file endpoints have nothing to rewrite. Anthropic reported this on December 28, 2026, for the Compliance API's generated-file download endpoint and its generated-file metadata endpoint.